"Why does our connector say **Test link only** again?" asks a developer of a podcast-editing app. Last week he had an open request with Anthropic so that podcasters adding the connector in Claude could create an account there. Since then, a teammate edited the OAuth app that the live server uses, and the edit started a review of the app.

That sequence explains the status. With sign-up from your connector, the Sign in with Claude beta feature that shows a **Continue with Claude** dialog box, a change that starts an app review cancels any open connector review request. The connectors in that request return to **Test link only** or **Not approved**, so either status in the Claude Console is expected here. He requests the connector review again after the app's review ends. Behavior can change during the beta.